A single sophisticated background has more impact than several elements competing with each other, in the view of the frontend prompt guide from Anthropic's AWS re:Invent 2025 demo. For performance, the same guide asks Claude to give priority to backgrounds implemented in CSS alone, using `transform` and `opacity`. Both points close the `<use_creative_backgrounds>` block of `prompts/FRONTEND_AESTHETICS_GUIDE.md`, in the archived GitHub repository `anthropics/riv2025-long-horizon-coding-agent-demo`.